**Getting a handoff note noticed after tool results**

An application sometimes passes along a decision, or a note handing off work, right after the results of a tool call. Opening that text with an introductory line reduces the risk of the model overlooking it. Without such a line, the note might be ignored. The model for which this Claude API guidance is given is Claude Opus 5.6.